**If I delete the Anthropic token volume from a pod spec, does that pod lose its way into the Claude API? Our federation rule matches on subject only.**

Don't count on it. Kubernetes pods all have a default-audience token projected already, apart from the volume you added for Workload Identity Federation (WIF). The audience is the token's `aud` claim. A federation rule with no `audience` matcher matches those default-audience tokens too, so a pod whose service account still fits the rule's `subject_prefix` is still holding a token that the rule matches.

Close the gap by adding `"audience": "https://api.anthropic.com"` to the rule's `match` block and setting that value on the `serviceAccountToken` projection of the pods that should have access. Anthropic then rejects default-audience tokens.